An Admin API key will not authenticate a request that lists, creates or changes federation issuers or federation rules in the Claude API, because these keys are not accepted there. The credential that works is an OAuth access token with the `org:admin` scope. This applies without exception to the Federation endpoints, which are the ones found under `/v1/organizations/federation_issuers` and `/v1/organizations/federation_rules` in the beta organization reference.